Entries under `egress.clusterCIDRs` add addresses to what the `cma-sandboxes` Helm chart blocks for Claude Managed Agents (beta) sandboxes on Kubernetes. The private address ranges don't belong there, since the chart blocks them already. The list is for your other addresses that sandboxes must not reach, and the cluster's Kubernetes API endpoint is a typical entry:

```yaml
egress:
  clusterCIDRs:
    - 203.0.113.10/32   # your cluster's Kubernetes API endpoint
```